`inference.credentials.supplier: oauth_exchange` gives a self-hosted Claude Managed Agents server short-lived tokens for its model gateway (`inference.provider: gateway`). The first step always happens: the server calls the HTTP callback at `inference.credentials.assertion.url`, a required setting, and receives a signed assertion. The second step trades that assertion for a token at an OAuth token endpoint, and the `inference.credentials.exchange` settings describe it. That group is optional as a whole. Omit it, and the server passes the gateway exactly what the callback returned.